The general manager of a bicycle distributor holds two reports. One measures results against the plan set in January, and the other measures them against the team's latest estimate. He wants both views on a single page.

The variance-analysis skill in Anthropic's finance plugin provides a three-way comparison framework for this. Each metric, such as Revenue, COGS (cost of goods sold) and Gross Profit, takes one row. The row shows Budget, Forecast and Actual, followed by the budget variance and the forecast variance, each in dollars and in percent:

| Metric | Budget | Forecast | Actual | Bud Var ($) | Bud Var (%) | Fcast Var ($) | Fcast Var (%) |
|---|---|---|---|---|---|---|---|
| Revenue | $X | $X | $X | $X | X% | $X | X% |
| COGS | $X | $X | $X | $X | X% | $X | X% |
| Gross Profit | $X | $X | $X | $X | X% | $X | X% |

The skill says qualified financial professionals should review such analyses before use in reporting.